**Resource URIs and MIME types in MCP**

Each resource in the Model Context Protocol (MCP), meaning a piece of data that a server exposes as context for a model, has a unique URI that identifies it. A document on disk might have this one:

```
file:///path/to/document.md
```

Besides its URI, a resource can declare its MIME type, such as `application/json`, so that its content is handled appropriately. Every resource has a URI, while declaring the MIME type is optional.